A client that checks for an event more than 60 seconds after it happened will usually find it in Anthropic's Compliance API. When the event is still absent, its kind may explain the delay, because Security posture activities and some `ccr_session_deleted` activities are allowed to lag. Everything else falls under the 1-minute availability window of the Activity Feed at `/v1/compliance/activities`.